**Proving that the newest deployment serves traffic**

Your tunnel already works, and you have just deployed the stack once more for the same Claude Enterprise MCP tunnel. Servers with a connector in claude.ai need no new one. What remains is evidence from the new deployment itself, so have a member ask Claude to use a connector tool again and again until it turns up. The evidence is status `200` or `202` on a `request completed` line, found in the log of this install's proxy container, `mcp-proxy`.